**`@anthropic-ai/claude-agent-sdk/sdk-tools` and tool output types**

`@anthropic-ai/claude-agent-sdk/sdk-tools` is the import path from which the TypeScript Agent SDK exports output types for built-in Claude Code tools. Each of these types represents the actual response data that its tool returns. `BashOutput`, for instance, describes what the `Bash` tool gives back, and `AgentOutput` describes the result of the `Agent` tool.

```typescript
import type { AgentOutput, BashOutput } from "@anthropic-ai/claude-agent-sdk/sdk-tools";
```